In atlasFindings, the plugin for eSentire Atlas on the Claude marketplace, three tools are named for findings, and one more is named for signal data:

```
get_finding
list_findings
update_finding
get_signal_data
```

Investigating findings across an eSentire Atlas environment is among the things the plugin's listing says it lets users do.